**Smaller transcripts, a 16 MB cache and faster tool rounds in Claude Code**

Edit-heavy sessions saw transcripts shrink by up to 79x once superseded file-history backups were pruned. Memory use fell when the file edit read cache was capped at 16 MB instead of holding as many as 1,000 full files. Print/SDK sessions with many MCP tools ran tool rounds up to 7x faster at high tool counts because tool-pool assembly was cached. All three gains came from one Claude Code release, version 2.1.208 of July 14, 2026.